**One agent wrote a note and the other still can't see it**

*Session A saved a memory and went quiet. Session B is running in a different self-hosted Claude Managed Agents sandbox with the same store and reads the old file. How long should B wait?*

The wait has no fixed length. A change reaches another running session only after both sessions have synced.

If A runs on an SDK worker (`EnvironmentWorker`), going idle uploaded its changed files immediately. That idle step is upload-only: it downloads nothing and deletes nothing. B picks up the new version at its own next sync, which happens after a sandbox tool call once the sync interval has passed. A session that makes no tool calls syncs nothing else until its final sync. Memory stores in self-hosted sandboxes are in beta.